While learning Claude on Amazon Bedrock, a student named Lucas tried a tiny experiment. He sent "Hi there!" twice with a marker asking Claude to reuse its work, and nothing was reused. He checked his syntax several times and found no mistake.

His message was simply too short for prompt caching. According to the Claude with Amazon Bedrock course, content must be at least 1024 tokens long to be cached. That count is the sum of all messages and parts that come before the cache point, the `{"cachePoint": {"type": "default"}}` part marking where cached content ends.

A single "Hi there!" falls well under the minimum, so nothing is cached. Repeating it about 500 times exceeds 1024 tokens and qualifies, which gives Lucas an easy Python test:

```python
user_message = {
  "role": "user",
  "content": [
    {"text": "Hi there! " * 500},
    {"cachePoint": {"type": "default"}}
  ]
}
```